A DevOps engineer has just set up his company's storage bucket for Claude traffic, and a colleague wants to start sending requests right away. He wonders whether the protections start the moment he saves the setting.

They might not. Anthropic's Enterprise Frontier Safeguards (EFS), which detects sophisticated misuse using data held in customer-controlled storage, comes with three guarantees: zero data retention, no operator human review, and no training on customer data. All three apply only once EFS is live with the customer's own bucket. On the Claude Platform, a new bucket usually takes effect within 10 minutes, but it can take longer. Until it does, data might go to Anthropic-managed storage, so requests sent during that window may not land in his bucket.